Google Ads conversions can be inaccurate or missing, actions can be duplicated, tracking can lag, and the quality of leads can be poor. Diagnosing these problems is the job of one of the 10 instruction-only skills in Automations.app's Google Ads Optimizer plugin for the Claude marketplace, the skill called `google-ads-conversion-qa`.